**YAML for switching off the browser UI on a self-hosted Claude Managed Agents server? And does it apply right away?**

It needs a restart. A self-hosted Claude Managed Agents server serves its console, the browser webpage at the API address, by default. To disable it, put this in the settings file:

```yaml
console:
  serve: false
```

When the file already contains a `console` section, don't create a second one: add the `serve: false` line to the existing section. When there is no such section, add it as shown. After saving, restart your servers so that they stop serving the console.